**Constraining a reply by writing its first words**

One way to steer the output of a Claude Messages API request is to write the opening of the answer yourself, so that the response picks up where your text stops. For a multiple-choice question, the final input message can be:

```json
{"role": "assistant", "content": "The best answer is ("}
```

The returned `content` carries on from there and could be `[{"type": "text", "text": "B)"}]`. This depends on model support: where the technique is unsupported, the API answers such a request with a 400 error. Ending `messages` with a partial `assistant` turn in this way is called prefill.